A brewery-supply shop's chatbot reuses one long product catalog in every prompt. While forecasting costs on newer models, its developer multiplies each input price by 0.1 to price the reused part, and the forecasts for several models come out too high.

The reused part is billed as a prompt cache read, and its share of the base input price depends on the model:

- **10%:** Claude Opus 4.7
- **5%:** Claude Opus 5.6, Claude Opus 5.5, Claude Sonnet 5.6, Claude Sonnet 5.5
- **2.5%:** Claude Fable 5.2, Claude Mythos 5.2, Claude Fable 5.1, Claude Mythos 5.1

Per million tokens, that gives $0.50 on Claude Opus 4.7 ($5 input), $0.20 on Claude Opus 5.6 ($4 input), $0.10 on Claude Sonnet 5.6 ($2 input) and $0.20 on Claude Fable 5.2 ($8 input). The forecast needs a separate multiplier stored for each model.